A recipe-planning assistant keeps suggesting a dish that a tester marked as disliked, and a developer wants to inspect what the agent has saved and how those notes changed. She wonders whether she needs a new permission.

On Claude Platform on AWS, the IAM action `aws-external-anthropic:GetMemoryStore` covers a memory store's metadata, every memory in it and the memory version history:

```text
GET /v1/memory_stores/{id}
GET /v1/memory_stores/{id}/memories
GET /v1/memory_stores/{id}/memories/{id}
GET /v1/memory_stores/{id}/memory_versions
GET /v1/memory_stores/{id}/memory_versions/{id}
```

She may already have it. The `AnthropicReadOnlyAccess`, `AnthropicInferenceAccess` and `AnthropicLimitedAccess` managed policies each contain a `Get*` wildcard that includes this action, so these policies grant access to memory contents as well as store metadata.